When a service account on Claude Platform authenticates through federation, the workspace-scoped permissions it can be granted depend on the role it holds in the workspace. That same role decides what actions the account can take there. The setting in question is `workspace_role`, chosen when the account is added with the Claude API's Create Service Account Workspace Member endpoint, `POST /v1/organizations/workspaces/{workspace_id}/service_accounts`.